**Migration plan: trying Claude Opus 5.6 beside Claude Opus 5.5 in fast mode**

This plan covers a service that already calls Claude Opus 5.5 (`claude-opus-5-5`) with fast mode, the setting that raises output tokens per second, and wants to add Claude Opus 5.6 (`claude-opus-5-6`).

**Step 1. Settle the platform.** Fast mode exists on the Claude API, Microsoft Foundry and both versions of Claude Models on Google Cloud, but model coverage differs. For Opus 5.6 it is available on Claude Models on Google Cloud (Anthropic managed) and Claude Models on Google Cloud (Google managed). Elsewhere in the lineup, it is available for Opus 5.5, Claude Fable 5.2 and Claude Mythos 5.2, and it is in research preview for Claude Opus 5.

**Step 2. Check the header before setting the speed.** Confirm that each model has fast mode on the chosen platform, then find out whether it needs a beta header. Certain models require `fast-mode-2026-02-01` on Messages API requests as well as `speed: "fast"`.

**Step 3. Count capacity once.** Where a platform offers fast mode for both Opus 5.5 and Opus 5.6, the two models draw on one fast mode rate limit. Adding the second model does not bring a second allowance. On the Google managed platform, Google Cloud is the party that manages rate limits and quotas.

**Step 4. Raise volume in stages.** Fast mode has ramp limits of its own. If a side-by-side comparison sharply increases fast mode usage, requests can fail with `429` while the service is still below its fast mode rate limit.